A podcast transcription service renews its customers' Claude tokens in a background worker. One renewal timed out, the job queue replayed it five minutes later with the same token, and that studio's connection was gone.

This follows from how refresh tokens behave in Linked billing, part of the Claude Platform OAuth beta. A refresh token is exchanged for a new pair of tokens, and each one works once. The only exception is a single repeat within 30 seconds, which exists to recover an answer that was lost. A refresh token sent again more than 30 seconds after its first use ends the customer's connection, and the studio has to be linked again.

A failed refresh should never be resent blindly. Some retries end the connection, and some failures mean pausing refreshes for every customer, so the worker must determine the kind of failure first.